Workload Identity Federation and `ant auth login` profiles split the work of authenticating the Anthropic Terraform provider on the Claude API. Federation is meant for pipelines and other automation. A login profile is meant for someone who runs Terraform themselves at a terminal. Whichever applies, look up the scope that your resources need before you set up the credential.